Tenants message an apartment building's assistant about leaks, trash pickup and parking. Claude answers some with the building's work-order function, some with a city web page, and some with both. The developer has sketched three separate handlers.

A single handler works on the Claude API. Gather a `tool_result` for each `tool_use` block, which marks a client tool that the app runs. If `stop_reason` is `"tool_use"` and results exist, send the response back followed by a user message containing only those results, with the same `tools`. Client-only turns and mixed turns both follow this path.

A turn that uses only server tools, which Anthropic runs, needs no `tool_result`, because its result blocks are normally in the response already. One exception needs its own check: when such a turn comes back suspended, for example with `pause_turn`, re-send it as-is.